# Predict the schema: reading Go struct tags the way the Claude SDK does

Claude learns a tool's parameters from a JSON schema. With the beta tool runner, the Go SDK generates that schema by reflecting on a struct that carries `jsonschema:` tags. Java derives it from an annotated input class, and Anthropic's C# example writes it manually in the `InputSchema` of a `BetaTool`. Since a Go developer does not write the schema itself, predicting it is a useful skill.

**Round one.**

```go
type CalculateSumInput struct {
	A int `json:"a" jsonschema:"required,description=First number"`
	B int `json:"b" jsonschema:"required,description=Second number"`
}
```

Property names come from the `json:` tags, so they are `a` and `b` in lowercase. A Go `int` maps to `"type": "integer"`. Both fields say `required`, so both are listed as mandatory:

```json
{
  "type": "object",
  "properties": {
    "a": { "type": "integer", "description": "First number" },
    "b": { "type": "integer", "description": "Second number" }
  },
  "required": ["a", "b"]
}
```

**Round two.**

```go
type GetWeatherInput struct {
	Location string `json:"location" jsonschema:"required" jsonschema_description:"The city and state, for example, San Francisco, CA"`
	Unit     string `json:"unit,omitempty" jsonschema:"enum=celsius,enum=fahrenheit,description=Temperature unit"`
}
```

*Which parameter is mandatory?* Only `location`. The `Unit` field has no `required` entry, and its `json:` tag adds `omitempty`.

*What values can `unit` take?* Either `celsius` or `fahrenheit`, since each repeated `enum=` entry contributes one permitted value.

*Does `location` have a description?* Yes. It sits in a separate `jsonschema_description:"..."` tag, whereas `Unit` places `description=...` inside its `jsonschema:` tag. The Go tool runner accepts both forms.